Joining a Claude Managed Agents stream while the model is already working on a request gets you no incremental text for the event being generated, even when the new connection opted in to previews. The response text reaches you instead as the buffered `agent.message`, which is emitted once the model request completes. To watch a reply being written, the connection has to be open before that model request begins. This timing condition belongs to event deltas, a beta feature enabled per connection through `event_deltas[]`.